A billing clerk at a law firm finds two loose ends on a Friday afternoon: a contact that was entered twice, and a client's check that arrived in the morning mail. He has been using Claude to review invoices all week and would like to have it remove the duplicate and record the check.

Neither job can be done that way. The 8am MyCase plugin connects Claude to MyCase, 8am's legal practice management software, and its listing names this limitation: "records can't be deleted and payments can't be recorded or moved through Claude; do those in MyCase." The clerk can still ask Claude to look up the contact and to review the client's invoices and trust balance. For the deletion and the payment entry, he opens MyCase itself and makes both changes there.